# Review comments on a history-rewriting helper for Claude Haiku 5.5 (Python)

The patch ports a Claude API harness from Claude Haiku 4.5. It rewrites an earlier message, turns thinking off, and resends everything else as is:

```python
thinking = {"type": "disabled"}
messages[edited_index] = rewritten_message
```

**Comment 1: the new model inspects this edit.** Claude Haiku 4.5 never ran the preserved-thinking prefix check, which confirms that the conversation before a replayed `thinking` block is unchanged. Claude Haiku 5.5 does. On 2026-10-14 an edited history gave a 400 with `prefix_mismatch_behavior` set to `"error"`, a `prefix_binding_mismatch` drop with `"drop_block"`, and a `thinking_mismatch_allowed` entry with the field unset.

**Comment 2: disabling thinking does not exempt old blocks.** Thinking from earlier turns is still checked. An edited history sent with thinking disabled and the beta header alone was seen to list `thinking_mismatch_allowed`.

**Comment 3: please don't add `block_binding` as the fix.** On Claude Haiku 5.5 it works only with `thinking: {"type": "adaptive"}`. Paired with `{"type": "disabled"}` it returns a 400, so `drop_block` isn't available on this code path. Also confirm the effort level: the model accepts `{"type": "disabled"}` at effort `high` or below.

**Requested change.** Either make the history append-only, or remove the thinking blocks from the edited turn onward:

```python
def strip_thinking_from(messages, edited_index):
    result = list(messages[:edited_index])
    for message in messages[edited_index:]:
        content = message["content"]
        if isinstance(content, list):
            content = [b for b in content if b["type"] != "thinking"]
        result.append({**message, "content": content})
    return result

messages = strip_thinking_from(messages, edited_index)
```